At a logistics company, developers keep adding outside tool servers to Claude Code, and the platform team cannot support them all. The team has been circulating a spreadsheet of approved servers.

Claude Code can hold that list itself. `allowedMcpServers` is an allowlist of the MCP servers that users can add, MCP being the open standard those servers use. This key can go in any settings file: user (`~/.claude/settings.json`), project (`.claude/settings.json`), local (`.claude/settings.local.json`) or managed, meaning the settings the organization deploys.

Because developers' own files can carry the same key, the platform team also wants `allowManagedMcpServersOnly`. It makes the managed MCP allowlist the only one that applies. That second key goes only in managed settings, so the team deploys it together with its `allowedMcpServers` list.